**One step in my monthly report is a variance calculation, and it has to be done identically every run. Can a Cowork skill handle that?**

Yes, that is what scripts are for. A skill in Claude Cowork is a folder that teaches Claude how to do a particular kind of work, and it can include scripts: small pieces of code that Claude can run for the parts of a process that should happen the same way every time. A variance calculation is a typical case. Other examples are a structured comparison, a chart formatter and a doc reformatter. Put the calculation into a script inside the skill, and Claude can run that code for the step whenever it does the report.